**Which Claude Code transcripts does Anthropic keep for 5 years?**

Five years is the retention period for a transcript that a user deliberately shares with Anthropic through one of three Claude Code commands. Two of them, `/bug` and `/share`, use the same reporting path as the third and therefore get the same period. That third command is `/feedback`, which sends comments about Claude Code to Anthropic, and Anthropic may draw on that feedback when improving its products and services.